No new approval is needed just because the Admin who approved a developer's app has left the customer's company. What that person set up belongs to the customer's Claude organization and not to them personally. It ties that organization to a user profile, the record in the developer's organization that stands for the customer. Linked billing, the beta feature that lets customers pay for Claude API usage through their own organization, calls this tie a connection.